**A colleague's automatic copy in Claude Desktop brought her projects and artifacts, and mine brought less. Will updating fix it?**

Partly. The automatic copy in Claude Desktop on third-party (3P) brings over sessions stored on the computer under an earlier third-party configuration, and how much comes with them depends on the version that ran it. From 5.11492.0 on, it also carries your projects, live artifacts, and the other migrated items. A copy that ran on an older version omitted some items or delivered them in a different form.

Updating can bring in some of what was left out. It doesn't alter anything that has already arrived, so items that came over differently stay as they are until you fix them yourself.